Saying no to a request for Reminders access doesn't switch off everything else: drafting a message or, with calendar permission, checking availability still works. The option to decline is always there, and a request shows up in the first place only if a particular feature depends on it. Claude for iOS handles permissions this way across its connections to the device's apps, such as Location, Calendar, Reminders and Health.